A warehouse inventory agent on Claude Fable 5.1 has a stock-lookup tool whose description includes the current shift name. The text is regenerated on each request. Whenever the shift changes, the agent's earlier reasoning stops being accepted, although the tool's name and inputs are the same as before.

This comes from the prefix check of preserved thinking on the Claude API, which verifies that what preceded a replayed `thinking` block is unchanged. Tools are part of that comparison, and they are compared as full definitions: name, description and `input_schema`. A description is not treated as loose commentary. Changing it on even one tool invalidates every thinking block produced before the change, reported as `prefix_binding_mismatch` with `pattern=tool_schema_changed`.

The repair is to freeze each tool's text for the life of the conversation. The stock-lookup description should be built once at the start, without the shift name being refreshed on later requests.